# Where Code Mode is available in Claude Desktop on 3P

Code Mode, the experimental Claude Code feature in which Claude writes scripts that call its tools, can be turned on by users of Claude Desktop on third-party (3P) under two conditions. Claude Desktop must connect directly to Amazon Bedrock, Amazon Bedrock Mantle, Google Cloud's Agent Platform, or Microsoft Foundry, and it must not be managed from the Enterprise Admin Console. Code sessions on the device and on Linux and macOS SSH hosts can then run in Code Mode. On devices configured from a bootstrap server or a managed source, certain policy keys still keep it off.